A pharmacy's refill line receives free-text messages, and its developer wants Claude to turn each one into a record. To stop mismatches, she builds the schema per request, fixing the patient's name as a `const` and matching the birth date with a `pattern`.

Structured outputs (`output_config.format` on the Claude API) fit the extraction job and are HIPAA eligible, but that schema breaks a firm rule. Protected health information (PHI) must stay out of the schema's property names, `enum` values, `const` values and `pattern` regular expressions. It belongs only in prompts and responses, where HIPAA safeguards apply.

The fix is a generic schema with the patient's details left in the message. In the Ruby SDK:

```ruby
class RefillRequest < Anthropic::BaseModel
  required :patient_name, String
  required :medication, String
end

message = client.messages.create(
  model: Anthropic::Model::CLAUDE_OPUS_5_6,
  max_tokens: 1024,
  messages: [{ role: "user", content: patient_message }],
  output_config: { format: RefillRequest }
)
```